**The two placements of `search_result` blocks**

`search_result` blocks in the Claude API, which carry text that the developer retrieved for retrieval-augmented generation (RAG) with citations, are accepted in two positions. The first is a user message, where the block can sit beside an ordinary text block holding the question. The second is inside a tool result, the content an application sends back after Claude has asked for one of its tools to run. With the Anthropic Go SDK, a user message holding such a block is built through `anthropic.NewUserMessage`.